An application that wants each number in a Voyage AI embedding to take one byte, instead of the four bytes of the default float format, has a signed and an unsigned option. Integers between 0 and 255 come from setting `output_dtype` to `uint8`. Integers between -128 and 127 come from setting it to `int8`. In both cases the returned embedding is a list of 8-bit integers, provided the chosen Voyage AI model supports that data type.